**Analysis as the deliverable: a PwC partner's use of Claude Code**

PricewaterhouseCoopers, known as PwC, is a global professional services firm whose services include audit, tax and consulting. Anthropic's customer Q&A with the firm noted that PwC and Anthropic had recently announced an expanded alliance reaching both client work and the firm's own operations. In that interview, partner Ussama Baggili described how his understanding of Claude Code changed with use.

Baggili said PwC's goal was to get people thinking differently by treating Claude as a capable colleague. His own starting point was coding, which he called the obvious entry point. He then discovered that a lot of what Claude Code is good at comes earlier, in the analysis that works through a problem before the coding begins. "The early realization was that the analysis itself was the deliverable," he said. A deliverable is the finished work product that a consulting firm hands to a client, and Baggili found that the analysis could be taken and polished into one. Seeing this altered his view of who should be using Claude Code.

Client reaction followed the same direction, by his account. Once he began producing decks and HTML deliverables with Claude Code, clients gravitated toward them. They could click through the material quickly, and it stopped being shelfware, a term for work that is delivered and then left unused. Work that had started as 100% coding moved toward non-coding output, and Baggili judged that output to be more valuable for PwC's clients.